Following two acquisitions, an event-planning company has itinerary builders spread over three clouds, each with a Claude API key pasted into its settings. The platform team wants each one to prove its identity using what its cloud already provides.

Workload Identity Federation fits: a workload presents a signed JWT from its identity provider and receives a short-lived Anthropic access token, with no static secret to store. The JWT's origin depends on the provider:

| Provider | Identity token |
|---|---|
| AWS | STS web identity tokens, or EKS projected service-account tokens |
| Google Cloud | Google-signed identity tokens from the metadata server |
| Microsoft Entra ID | Managed Identity through the Azure Instance Metadata Service (IMDS), or Entra Workload ID on AKS |

This setup is for workloads that call the Claude API directly. Calling Claude through a cloud platform's own endpoint uses that platform's credentials instead.